**Worked example: planning a deployment plugin with /plugin-dev:create-plugin**

Suppose a developer wants a Claude Code plugin that deploys an application and checks the result, and uses the plugin-dev toolkit's `/plugin-dev:create-plugin` command to plan it.

**Step 1: starting the command.** The command accepts an optional plugin description, which it reads through `$ARGUMENTS`. Its frontmatter in `plugins/plugin-dev/commands/create-plugin.md` allows the tools Read, Write, Grep, Glob, Bash, TodoWrite, AskUserQuestion, Skill and Task. The developer runs it with no description.

**Step 2: discovery.** Because the purpose is unclear, Phase 1 directs Claude to ask what problem the plugin solves, who will use it and when, what it should do, and whether similar plugins exist to reference. A clear description would instead have led Claude to summarize it and identify a type such as integration, workflow, analysis or toolkit. Either way, Claude confirms its understanding first, and the phase yields a statement of purpose and target users.

**Step 3: mapping needs.** The command pairs skills with specialized knowledge or user-initiated actions, agents with autonomous tasks, hooks with event-driven automation, MCP (Model Context Protocol) with external services, and settings with user configuration in `.local.md` files. Deployment is user-initiated, so it becomes a skill. Autonomous validation becomes an agent.

**Step 4: design questions.** For the skill, Phase 3 asks what triggers it, what knowledge it provides and how detailed it is. Since users invoke it, Claude also asks about arguments, tools, and whether it runs interactively or automatically. For the agent, Claude asks whether it triggers proactively or reactively, which tools it needs, and what format its output takes.

**Step 5: a deferred answer.** The developer replies "whatever you think is best". The command then has Claude offer specific recommendations and obtain explicit confirmation of them.